Priya manages access for a logistics company whose automated jobs call the Claude API. A teammate sends her the ID of one outside login provider that their organization trusts and asks which address it was registered with. She needs that one record and nothing else.

The Claude API calls such a record a federation issuer: a registered external OIDC identity provider. Its Get Federation Issuer endpoint retrieves a single issuer by ID:

```
GET /v1/organizations/federation_issuers/{federation_issuer_id}
```

Priya puts the ID, which begins with `fdis_`, in place of `{federation_issuer_id}` and receives a `FederationIssuer` object. In the example response, that object includes `name` and `issuer_url`, which answers her teammate's question. The call needs an OAuth access token with the `org:admin` scope, because this endpoint does not accept Admin API keys.